Non-interactive mode in Claude Code runs Claude from a script and lets you capture the output without opening a terminal. It differs from a `claude-cli://` deep link, which opens Claude Code in a new terminal window with a pre-filled prompt that waits for someone to press Enter. Use non-interactive mode when automation needs Claude's output, and a deep link when a person should review and send the prompt.